A test that checks whether your code alters earlier conversation content needs a list of the thinking blocks that Claude's API discarded, each with a reason such as `prefix_binding_mismatch`. Counting tokens won't supply that list. On the Claude API, the count covers only what remains once dropped blocks are left out, and nothing in the result names them. The list is the `input_transformations` array, which token counting doesn't return. Read it from a Messages response, from a model that supports thinking, sent with the beta `thinking-binding-controls-2026-08-01`.